**Q: To speed up Claude for Manufacturing setup, can I paste our ERP's API key into the chat and let Claude configure things?**

A: Don't. The `onboarding` skill tells Claude never to accept a credential in conversation, because API keys and client secrets go into connector settings. If someone pastes one anyway, Claude is instructed to state three things plainly: the credential should be rotated because it has touched the transcript, nothing was done with it, and connector auth happens in Claude's connector settings. So the pasted key goes unused and you have to rotate it. The skill also treats connector auth as something the owner always initiates, with Claude guiding and never connecting a tool for you.